# Self-test: linked billing refusals on the Claude API

These questions cover linked billing, the Claude Platform OAuth beta in which an app bills Claude API requests to a customer's organization through a user profile. Answer each before reading on.

**Q1. A script uses an API key that isn't bound to a service account and sets `bill_to: "user_profile"` in `billing_policy`. What happens?**
It is refused with `403 user_profile_not_billable`. Only two credentials can bill a customer: the app's operator service account and a customer's access token. A service account that operates no OAuth app, such as a replaced operator, is refused too. The request needs correcting.

**Q2. A customer shows a credit balance above $0 USD but gets `402 linked_organization_spend_limit_reached`. Is that a bug?**
Not necessarily. Some credits can't pay for linked billing requests, so a positive balance can still produce this error. If the customer has just bought credits, the purchase may not have applied yet, and trying again later is the right move.

**Q3. Your organization is limited to billing customers. You updated a profile with `"access_type": "passthrough"` two minutes ago and still see `403 linked_billing_required`. Why?**
A profile whose `access_type` isn't `passthrough` causes that error, so the update was the correct fix. It can take about 10 minutes to take effect.

**Q4. The customer shows as Linked, the request is correct, and their organization pays Anthropic directly with billing set up. `user_profile_not_billable` continues. What next?**
The remaining cause is one that only Anthropic can see. Take the ID of a refused request (the `request-id` header on `/v1/messages`) and send it to Anthropic support, or to your Anthropic account team if you have one.